Before a workshop on AI spreadsheet tools, an instructor named Lucía has to tell twenty students what to install. She wants a short list that separates the essentials from the extras.

For Anthropic's Excel Demo, the Electron desktop sample built on the Claude Agent SDK, the prerequisites are these:

- Node.js 18+ or Bun. Either one will do.
- An Anthropic API key, obtained at console.anthropic.com.
- Python 3.9+, which is needed for the Python agent examples.
- LibreOffice, which is optional and is used for formula recalculation.

Lucía can therefore mark a JavaScript runtime and the API key as required for everyone, add Python 3.9 or later for students who will run the Python examples, and list LibreOffice as an extra. Local laptops suit the exercise, since the Excel Demo is for local development only and not for production or use at scale.